Nadia is writing the approval logic for a research assistant. It remembers a user's consent by recording each file's fingerprint. One server breaks her code: where she expected a list of files for a workflow, its entry contains only the word `"dynamic"`.

SEP-2640, the Model Context Protocol (MCP) Skills Extension (created 2026-04-23, Final), addresses this case. Normally a host application binds a persisted approval to a skill entry's `resources` set, meaning every `uri` and `digest` seen at approval time. (A skill is a directory with a `SKILL.md` of instructions.) When `resources` is `"dynamic"`, the skill cannot be content-bound.

Nadia has a choice and a constraint. Her host MAY simply decline to load such a skill. If it does support them, it MUST NOT treat a persisted approval as covering whatever content the server happens to serve now.